A fitness studio's social media manager edits a few short clips each week. The owner now wants far more video as new locations open, and the manager wonders whether one company covers both the quick clips and the larger volume.

Mirage offers a product for each need. Its entry under Creative content in Anthropic's "Powered by Claude" directory, a curated list of businesses that use Claude, names two products. Captions is for generating and editing short-form videos, which matches the weekly clips. Mirage Studio is for scaling video production, which matches the owner's plan.

Although Mirage appears among businesses that use Claude, its listing says that both products are powered by Mirage's foundation models. The listing also claims that they let creators, teams and brands ship more often, with higher-quality content.